**`remoteControlAtStartup` on managed computers (Claude Desktop v4.4212.0 or later)**

`remoteControlAtStartup`, set to `false` in a computer's highest-ranked MDM policy or managed settings file, stops Claude Desktop sessions there from connecting automatically to Remote Control, the feature that shows sessions on a person's other devices. It wins even when the key is `true` in server-managed settings.

```json
{
  "remoteControlAtStartup": false
}
```

Don't use a user-level `HKCU` registry value for this. People can still turn Remote Control on for a session themselves, and preventing that requires the admin console. The behavior requires Claude Desktop v4.4212.0 or later.